# Where Does This Instruction Belong? A Claude Code Decision Guide

Anthropic's June 18, 2026 article on steering Claude Code matches kinds of instruction to methods. The questions below apply that matching.

**Is it project context needed all the time?** Put it in CLAUDE.md. If it is a standard for every repository in the organization, such as a security policy or compliance requirement, a centrally managed CLAUDE.md can be delivered to developer machines via MDM or config management, and no individual setting can exclude it.

**Is it a hard constraint?** Write a rule. A file-specific constraint like "migrations are append-only" fits best as a path-scoped rule, one that loads only for matching files. Anthropic prefers this to a nested CLAUDE.md for a cross-cutting concern or a file found in multiple, but not all, corners of the codebase.

**Is it a reusable procedure?** Use a skill.

**Must it be deterministic automation?** Use a hook.

**Is it work to delegate?** Use a subagent, especially for parallel work or isolated tasks such as log analysis, deep search or a dependency audit. Its name, description and tool list load at session start, its body loads only when called via the Agent tool, and only its final summary plus metadata returns from its own context window.

**Is it a global change?** Two options exist, and neither is ever compacted. For a significant role change, such as code assistant to general assistant, choose an output style, which overwrites the default system prompt at high context cost. For tone, response length or formatting, append the system prompt with a CLI flag. The append lasts for that invocation only, at moderate cost because it is cached after the first request.